Tomasz, a mobile developer, comes back from a week off to find his pull request in poor shape. Two checks are red, the branch conflicts with newer work, and a reviewer has left comments. He would like help clearing all of that, but he doesn't want a helper that signs off on the change or pushes it into the main code.

PR Steward fits that description. It is one of the two agents that Anthropic released in public beta as part of Claude Ship on November 23, 2026, for GitHub repositories on Team and Enterprise plans. It works on failing checks, merge conflicts and review feedback. Anthropic says it is designed not to approve or merge pull requests. In Claude Ship, approval is the job of a separate agent, Claude Approvals, and the organization's settings and GitHub branch rules determine what merges.